After uploading a master agreement and five amendments, a contracts manager expects to see Claude's notes on each file before the finished history appears, and asks a colleague why no such list showed up. The absence is intended. The amendment-history skill, in the commercial-legal plugin of Anthropic's claude-for-legal repository, tells Claude to build a working index of the documents before producing any output. That index comes from reading each document in chronological order and extracting its type, execution date, parties and the provisions it modified, added or deleted. The skill's instruction for the index is to "Use it internally to drive the output — do not show it to the user." What the contracts manager receives is the finished result, either a summary of all changes or a trace of one provision, built from that hidden index.